**Getting the spending caps that currently apply**

Month end is close, and Lucía in finance wants to know which spending caps are in force in her company's Anthropic organization. Until now she has pieced the answer together from old approval emails, and two of them contradict each other.

An engineer on her team can pull the answer with the Anthropic TypeScript SDK. The method `client.organization.spendLimits.effective.list({ ...params })` lists the effective spend limits. It sends GET /v1/organizations/spend_limits/effective and returns a `SpendSummariesPageCursor`, which is a page of spend summaries. The method lives on the `effective` sub-resource of `spendLimits`, needs no ID as a positional argument, and takes only a params object.

```ts
// client is the Anthropic SDK client; params holds the request parameters
const effective = await client.organization.spendLimits.effective.list({ ...params });
// effective: SpendSummariesPageCursor
```